**Q: We're a small shop on the Start usage tier and never applied for the fast mode preview. Are we locked out for Claude Opus 5.5?**

No application is needed anymore. Fast mode for Claude Opus 5.5 left research preview on October 15, 2026, and the access request went away with it. The model also received a default fast mode rate limit in the Start, Build, and Scale usage tiers, which includes yours.

That same day, fast mode for Claude Opus 5.5 became available on Claude in Microsoft Foundry, for deployments hosted on Azure. The graduation was specific to Claude Opus 5.5: fast mode for Claude Opus 5 and Claude Opus 4.8 stayed in research preview.